A front-end developer follows a friend's setup checklist step by step. Two of the slash commands on it aren't available in his work session, so he tries typing one as a shell subcommand and has no luck with that either. His company reaches Claude through Amazon Bedrock.

The two Claude Code commands are `/design-sync` and `/import`. Both are unavailable on cloud providers and through a Claude apps gateway. The restriction on `/import` also covers its subcommand form:

```
claude import
```

Switching from the slash form to the shell form is therefore no workaround. Commands as a feature work in Claude Code on every provider, and these two are among the exceptions with provider-specific differences. To use `/design-sync` or `/import`, he needs a session that isn't running on a cloud provider and isn't going through a Claude apps gateway.